**Q: Can an MCP tool stop partway through a call, ask the client for something, and then finish?**

Yes, on a modern-era Model Context Protocol connection, meaning the 2026-07-28 revision. The feature is called multi-round tool results (MRTR). In place of a final result, the tool returns `input_required` with a request embedded in it. That embedded request can be an elicitation (a request for more information), a sampling request, or a `roots/list` request.

The client answers it and sends the `tools/call` again under a fresh JSON-RPC id. This repeats until the call reaches `complete`. To watch it in the MCP Inspector, set the server's Protocol Era to `modern` or `auto`, because the default, `legacy`, connects with a plain `initialize`.